On some managed devices, Claude Desktop shows no **Switch and restart** prompt even though the administrator has required users to move to the organization. The cause is a managed profile that sets either an inference provider or bootstrap keys: as long as the app is open on that profile's configuration, the prompt stays hidden. This holds even when the Enterprise Admin Console has **Require this organization in Claude Desktop** turned on.